# Comparison: inventory, governance and agent security on the Claude Compliance API

The Claude Compliance API makes Claude activity available to outside security platforms for Claude Enterprise plans and Claude Platform customers. The seven integrations below deal with governing AI use and AI agents. MCP stands for Model Context Protocol.

| Integration | What it looks at | What it delivers |
|---|---|---|
| aizome | Users, agents, projects, skills, MCP servers, connectors | Discovery of how Claude is used, plus audit reports |
| Apiiro | Active AI coding agents, MCP servers, skills, plugins (from the activity feed) | Unsafe or unauthorized components, found with its software supply chain risk model |
| Alignmt AI | Compliance API activity | A risk-scored inventory of AI resources |
| Airia | Claude usage | Policy enforcement, automated compliance reporting, continuous audit trails |
| Air | Endpoint, cloud and SaaS agents | Posture management, real-time runtime protection, supply-chain governance |
| Akeyless Security | Systems that Claude agents act on: databases, cloud services, SaaS APIs | Secretless, just-in-time access with a full audit trail |
| Bay | Claude on endpoints, containers and browsers | Real-time visibility and enforcement |

## Telling similar entries apart

Both aizome and Alignmt AI produce inventories. The one from aizome catalogs Claude usage across the organization, while Alignmt AI attaches risk scores and calls out autonomous automations, write-capable connectors and sensitive-data exposure.

Supply chain appears twice. Apiiro correlates activity feed data with a risk model, and Air includes supply-chain governance as one part of its agentic security platform.

Audit trails also appear twice. Airia's run continuously across Claude usage, and Akeyless Security's record every action an agent takes with the access it was granted.